The **Claude's access** table on a channel's page in Claude Tag shows which level is in effect for each GitHub repository in that channel. Open the page from **Claude's access > Channels** (claude.ai/admin-settings/claude-tag?access=channels). The table marks a repository **Read-only** when nothing that applies to the channel gives Claude write access to it, so the mark reflects every grant that reaches the channel.